**Where do I verify a domain for account events in the Compliance API Activity Feed, and will last month's events fill in afterward?**

Use the **Verify your domain(s)** step in the guide [Set up single sign-on (SSO)](https://support.claude.com/en/articles/13132885-set-up-single-sign-on-sso). Last month won't fill in: recording of account-level activities begins at the moment of verification, and unrecorded earlier activity isn't backfilled.

Two limits affect planning. Subdomains are treated individually, so `eu.example.com` needs its own verification even when `example.com` is done. And a domain you have no way to verify, `gmail.com` for instance, leaves those members' account activities unrecorded. One caution: where the parent organization requires SSO, a newly verified domain inherits that requirement for the same products.